Claude told a lab technician at a biotech startup that it couldn't fetch the freezer inventory, and the engineer who deployed the MCP tunnel in Claude Enterprise with Docker Compose ran this right away:

```bash
docker compose logs --since 2m mcp-proxy | grep "request completed"
```

Two outcomes would mean the tunnel isn't verified. One is that no line exists for the call, judged by the connector's hostname in `request_host`. The other is a line whose `status`, the MCP server's response, is anything besides `200` or `202`. A `401` logged before the technician signed in is normal and doesn't count as the call's result.

In the engineer's case there was no line at all, even though the command ran within the 2-minute window. The tunnel can't be declared working, so the next job is to find where the request failed before handing the connector to the rest of the lab.